**MCP Roots: user interaction model**

Roots, the Model Context Protocol (MCP) feature (deprecated as of version `2026-07-28`) by which clients expose relevant filesystem locations to servers, usually reaches users through workspace or project configuration interfaces. One example is a workspace or project picker where the user selects the directories and files the server should have access to. An implementation can pair such a picker with automatic workspace detection based on version control systems or project files. MCP mandates no particular interaction model, so any interface pattern that suits the implementation is allowed.